`.agent(&agent_id)` and `.environment_id(&environment_id)` are the two builder calls that tell the Anthropic Rust SDK which agent and which environment a Claude Managed Agents (beta) session uses. Both take the ID of a resource that has already been created. Calling `.build()` afterwards yields the `SessionCreateParams` value that is passed to `client.beta().sessions().create`.

```rust
use anthropic::types::beta::sessions::SessionCreateParams;

let params = SessionCreateParams::builder()
    .agent(&agent_id)
    .environment_id(&environment_id)
    .build();
```

The agent method is named `agent`, while the environment method carries the `_id` suffix.